`clid_` is the prefix of the client ID that a Linked billing (beta) OAuth app receives on Claude Platform. The Claude Console shows the ID at the top of the app's page, and the value is public. It travels with every request to `auth.claude.com`, which is Anthropic's authorization server, and that includes the redirect taking a customer to the approval page.